**SDK spellings of the thinking budget parameter**

`BudgetTokens`, `budgetTokens` and `budget_tokens` all name one thinking parameter of the Claude API:

| Spelling | Where it appears |
| --- | --- |
| `budget_tokens` | Claude API parameter name |
| `budgetTokens` | Java and PHP SDKs |
| `BudgetTokens` | C# and Go SDKs |

The spelling makes no difference to the outcome on newer models. Claude 4.7 and later models return a 400 error for the parameter under each name. On Claude 4.6 and later models, use adaptive thinking and control thinking depth with effort.